**Q: I run Code sessions in Claude Desktop over SSH. My habit is to restart everything after my laptop sleeps, because messages used to hang. Was that ever addressed?**

It was, in Claude Desktop v1.21459.0 on 2026-07-14. That release improved SSH session connection handling in Code in three ways. Messages no longer hang after the computer wakes from sleep, sessions recover from repeated disconnects, and a reconnecting indicator appears while the connection is being restored. Your restart habit fits the behavior before that version. With v1.21459.0, check for the reconnecting indicator after the laptop wakes, since it tells you the SSH session is restoring its connection.